Claude Code has its own low-balance notice, which looks like this:

```text
Credit balance too low · Add funds: https://platform.claude.com/spending/billing
```

It is displayed when two conditions hold together. The Claude Console organization holds only the API credits included with a Claude Max, Ultra, or Team plan, and it sends a request that those credits don't cover. A Claude Code session is an example of such a request.